When effort is configured in several places in Claude Code, the environment variable `CLAUDE_CODE_EFFORT_LEVEL` outranks `--effort`, `/effort`, the `effortLevel` setting and the `modelSettings` setting. One limit stays in force above it: a `maxEffortLevel` cap. The level values are `low`, `medium`, `high`, `xhigh` and `max`, for supported models only, and the set on offer varies by model. If `/effort` seems to be overridden, print the variable to see whether it is set:

```bash
echo $CLAUDE_CODE_EFFORT_LEVEL
```